**Zoom keeps answering `Invalid redirect` during my Team Chat OAuth setup. That's a scopes problem, isn't it?**

It isn't. According to the Team Chat OAuth setup example in the Zoom plugin for Claude (anthropics/knowledge-work-plugins), `Invalid redirect` signals a redirect URL mismatch: the URL used in the code exchange differs from the one in your Zoom Marketplace configuration. The code exchange is the POST to `https://zoom.us/oauth/token`, which carries the URL in its `redirect_uri` parameter, so compare that value with the Marketplace setting. Missing scopes are tied to a different error in the same example, `Invalid access token, does not contain scopes`.